Sana is a consultant who pays for Claude's Max plan herself and has connected the work account that her firm issued, where write tools are enabled. She has Claude send her project partner a brief chat update several times a day, and the approval prompt appears every time.

That prompt is the default for the Teams message tools in Claude's Microsoft 365 connector. On Free, Pro, Max and Ultra plans, outside "Automatically approve" mode, Claude asks before it sends a Teams chat message or posts or replies in a channel. Sana can choose Always allow for these tools, as for any other tool, and Claude will then use them without asking each time. Team and Enterprise plans follow different rules, which depend on admin settings and dates.